**`McpServerStatusConfig` in the TypeScript Agent SDK**

`McpServerStatusConfig` describes the configuration of an MCP (Model Context Protocol) server in the form that `mcpServerStatus()` reports it. The Claude Agent SDK for TypeScript defines it as a union of every MCP server transport type, so a value of this type is one of five configuration shapes. It appears as the optional `config` field on each `McpServerStatus` object.

```typescript
type McpServerStatusConfig =
 | McpStdioServerConfig
 | McpSSEServerConfig
 | McpHttpServerConfig
 | McpSdkServerConfig
 | McpClaudeAIProxyServerConfig;
```